An orchard cooperative keeps its harvest-logging service on one cluster per valley and wants Claude to use all of them. The developer's sketch shows a single root of trust at the top, with the same automated install repeated underneath for every valley.

MCP tunnels in Claude Enterprise can work with one shared certificate authority (CA), but not through a setup token. With a setup token, the setup component of the tunnel stack (the software that you deploy) creates the CA, and several clusters can't share it.

The cooperative needs its own certificates. The developer creates the CA, and an Owner or Primary Owner adds it in claude.ai. Each stack then needs a connect token, but no setup token and no access to `api.anthropic.com`. Supplying the server certificate for the stack's proxy is optional, unless the CA key must stay out of the deployment or the rollout uses `kubectl apply` or Kustomize.